Memory tool files on the Claude API (Claude 4 and later models) carry over into a new conversation when two things are unchanged. First, the new request sends the same `tools` entry as before:

```json
{"type": "memory_20250818", "name": "memory"}
```

Second, the handler, which is the application code that runs Claude's memory operations, serves the same store. Memory lives in the application, so that store is what connects one conversation to the next.